**Since Claude fast mode is the same model, a prompt cached at fast speed should be reusable at standard speed, correct?**

It isn't reusable. Fast mode does run the same model with a faster inference configuration, but requests at different speeds do not share cached prefixes. A prefix cached by a Claude API request with `speed: "fast"` can't be read by a standard-speed request.

You'll notice this most in fallback logic. Suppose a fast request to Claude Opus 5.5 hits a rate limit and your code resends it without `speed: "fast"`: that retry results in a prompt cache miss. The alternative is to stay at fast speed and let the SDK retry the `429`, since the `retry-after` delay for fast mode rate limits is typically short.